A head of talent hears her sales colleagues discussing a new contact data tool for Claude. Her recruiters currently use RocketReach, and she asks whether the tool is meant for teams like hers and where it sits among products she already knows.

The tool is Lusha, a plugin for finding and enriching business-to-business contacts and companies. Lusha's Claude marketplace listing says it is built for sales, marketing, RevOps (revenue operations) and recruiting, so her function is one of the four named audiences.

In the same listing, Lusha positions itself as "A modern alternative to Apollo, ZoomInfo, Clay, RocketReach, Clearbit and Cognism." That comparison is Lusha's own claim about itself. Her team can try the plugin without an API key, since it takes one sign-in and works with every Lusha plan, including Free.